**Q: I'm new to this and I've been reading my agent's whole transcript after each run. How did that go for a team like Outtake?**

They started the same way and hit a wall. Early on, the Outtake team manually reviewed the performance of their Recon Agent, a cyber investigator built on Claude, every time it ran. Anthropic's July 22, 2026 article describes reading a 30-minute transcript of everything the agent did as brutal and says it doesn't scale. Jack Hayford, engineering lead for Outtake's agent platform, put the cost this way: "In modern agent development, evaluating the output is the most expensive step in the loop." Outtake's takeaway was to use those manual reviews as a roadmap to automated evals.